**Writing a cleanup function for rejected thinking blocks**

*No betas allowed in my codebase. When Claude Fable 5.2 returns the history-editing 400, I plan to pop the block at `messages.N.content.M` and resend. Edge cases?*

Popping that single block falls short. To clear the Claude API's "bound to a different conversation" error by hand, remove the named thinking block and every thinking block that comes after it.

Two history shapes need a wider sweep. If the conversation holds `role: "system"` messages, or has two messages in a row with the same role, remove all thinking blocks, earlier ones included.

Retry once with the cleaned history. Then find what changed the system prompt, tools or an earlier message, and stop it from doing so.